`webinar:read:list_webinars` is the granular OAuth scope for Zoom's "List webinars" endpoint, and `webinar:update:status` is the scope for "Update webinar status". Both pairings come from the granular scopes reference in the Zoom plugin, a partner-built Claude plugin in Anthropic's knowledge-work-plugins repository. That reference also gives suffixed variants for each: `webinar:read:list_webinars:admin` and `webinar:read:list_webinars:master` for listing, and `webinar:update:status:admin` and `webinar:update:status:master` for the status update.